**Reading one version of a skill in the Claude API**

A skill stored through the Claude API can have several versions, and the Get Skill Version endpoint retrieves one of them. The method is GET, and the path names both the skill and the version:

```
GET /v1/skills/{skill_id}/versions/{version}
```

Both placeholders are string path parameters. `skill_id` is the skill's unique identifier. Its format and length may change over time, so a client should not depend on the shape that IDs have today. `version` accepts either a version ID or the literal word `latest`, which resolves to the skill's most recent version. One exception applies: a request that carries the `skills-2025-10-02` beta header addresses versions by their Unix epoch timestamp instead.

Two headers are defined for the endpoint, `anthropic-version` and `anthropic-workspace-id`. Each is a string, and each is optional.

A successful call returns a `SkillVersion` object. An example 200 response looks like this:

```json
{
  "id": "id",
  "created_at": "2024-10-30T23:58:27.427722Z",
  "description": "description",
  "name": "name",
  "skill_id": "skill_01JAbcdefghijklmnopqrstuvw",
  "type": "skill_version"
}
```

The example body has six fields. `type` holds the value "skill_version", `created_at` holds a timestamp, and `skill_id` holds a skill identifier such as "skill_01JAbcdefghijklmnopqrstuvw". The remaining three fields are `id`, `name` and `description`.